A platform engineer named Tomás wants usage and cost data from the Claude Code work his company runs in the cloud, and he has no machine to log in to and configure. He needs to know where the switches go.

Claude Code exports metrics and events through OpenTelemetry (OTel). For cloud sessions in Anthropic-hosted environments, `CLAUDE_CODE_ENABLE_TELEMETRY` and the `OTEL_*` variables go in one of two places. The first is the `env` block of the organization's server-managed settings:

```json
{
  "env": {
    "CLAUDE_CODE_ENABLE_TELEMETRY": "1",
    "OTEL_METRICS_EXPORTER": "otlp",
    "OTEL_LOGS_EXPORTER": "otlp",
    "OTEL_EXPORTER_OTLP_PROTOCOL": "http/json",
    "OTEL_EXPORTER_OTLP_ENDPOINT": "https://collector.example.com"
  }
}
```

The second is the cloud environment's own environment variables, which configure only the sessions in that environment. Server-managed settings don't configure Claude Tag sessions, while the environment's variables do reach them. Credentials don't belong in an environment's variables, since anyone using the environment can read them.